A crossword publisher found its clue-writing agent leaking answers into the clues and put it on hold. Two days later, the team plans to return its database to a copy taken a week ago and assumes that the hold will survive.

On a self-hosted Claude Managed Agents server, it won't. A restore undoes each pause, forced stop, archive, and delete that came after the backup, so the clue-writing agent comes back unpaused and sessions deleted during the week reappear.

The way to keep the pause is to control the order of the restart: keep sandboxes from starting until someone has repeated those pauses, forced stops, archives, and deletes. That person needs an administrator's credential and a terminal set up the same way as for pausing an agent.